Chronograph is a portfolio monitoring and analytics platform that serves institutional private equity investors. Anthropic's customer case study on the company lists it as a medium-sized financial services firm in North America, with more than 150 employees, that uses Claude Enterprise. The case study reports that Chronograph supports more than $4 trillion in client capital and counts a majority of the world's largest General Partners and Limited Partners among those it serves.